One tool makes up the entire tool list of the Claude marketplace plugin that brings Claude Motion videos into Mirage for further editing. A person reading the plugin's page on claude.com finds no second or third tool beside it. The identifier of that lone tool is `import-claude-motion-from-url`, and the plugin that provides it is Claude Motion to Mirage.